Changing only the gateway leaves the job half done when preparing self-hosted Claude Managed Agents for replies that aren't streamed. Suppose an operator lengthens the model gateway's read timeout but leaves a proxy of that gateway at a shorter value. The proxy still needs the update. Every read timeout involved, on the gateway and on its proxies, should equal the server's model call limit, `limits.model_call_timeout`, or 20 minutes if the default is in effect.